**Q: Do I pass my `ANTHROPIC_API_KEY` as the bearer token when creating a Workspace on Anthropic-managed Google Cloud? That's what my old script did.**

That script matches the direct Claude API example, which sends `Authorization: Bearer $ANTHROPIC_API_KEY` to `api.anthropic.com`. On Google Cloud (Anthropic managed), a Create Workspace request (the beta endpoint `POST /v1/organizations/workspaces`) authenticates with a Google Cloud access token instead. The header name and the `Bearer` scheme stay the same, but the token comes from the `gcloud` command line:

```bash
-H "Authorization: Bearer $(gcloud auth application-default print-access-token)"
```

Keep the double quotes around this header. They let the shell run `gcloud auth application-default print-access-token` and substitute its output into the value before curl sends the request to `claude.googleapis.com`.